**My `values.yaml` already has a `tunnel:` block. Do I paste the forward proxy snippet underneath as a second one? (Claude Enterprise MCP tunnel, Helm.)**

Merge it instead. Reuse keys that already exist, such as `tunnel`, and add the new values beneath them. Both the setup component and the tunnel client need the forward proxy's address in `HTTPS_PROXY`, each through its own `extraEnv`:

```yaml
setup:
  extraEnv:
    - {name: HTTPS_PROXY, value: "http://proxy.example.corp:3128"}
tunnel:
  client:
    extraEnv:
      - {name: HTTPS_PROXY, value: "http://proxy.example.corp:3128"}
```

Replace the host and port with your own, keep the `http://` prefix, and leave credentials out of the address. If Argo CD manages a stack that is already running, turn off automated sync until you have verified the result.